Accepting the terms, picking **Customer use**, and linking a further organization share one property: once made, the company has no way to reverse them on its own. The three are examples, and the list is not stated as complete. A company meets these choices in the Verification Portal, Anthropic's site for program applications, when it follows an approval from a vendor's link by setting up Enterprise Frontier Safeguards, which is in beta.